Claude's memory is on by default for members of most Team and Enterprise organizations created on or after October 31, 2026 (Pacific Time), according to an update from Anthropic. If a member previously turned memory off using the same account, it stays off. Nothing changes for organizations created before that date. Owners can still turn memory off for their organization in Organization settings.